**Reviewing a teammate's Claude Managed Agents webhook consumer. What delivery quirks should the code tolerate?**

Look for handling of repeats and of reordering.

Managed Agents (beta) can deliver one event to an endpoint more than once. The top-level `event.id` is unique per event, not per delivery, so the code should remember the IDs it has processed and discard a second arrival.

Order isn't guaranteed either. A `.deleted` event may land before the `.archived` event for the same resource, and `session.status_idled` may show up ahead of `session.outcome_evaluation_ended` even when the outcome was produced first. Flag any logic that infers state from arrival sequence. The handler should fetch the resource named in `data.id` and use what comes back; deletion events leave nothing to fetch, so they're treated as final.